**How do I time a Claude call at every effort level in Python? Short version, please.**

Effort sets how many tokens Claude spends on a response. Anthropic's sweep reads `time.monotonic()` before each request, subtracts afterward, and prints output tokens, thinking tokens and seconds:

```python
import time
import anthropic

client = anthropic.Anthropic()
prompt = "Should a small team adopt feature flags? Answer in under 200 words."

for effort in ("low", "medium", "high", "xhigh", "max"):
    started = time.monotonic()
    response = client.messages.create(
        model="claude-opus-5-6",
        max_tokens=16000,
        output_config={"effort": effort},
        messages=[{"role": "user", "content": prompt}],
    )
    seconds = time.monotonic() - started
    details = response.usage.output_tokens_details
    thinking = details.thinking_tokens if details else 0
    output = response.usage.output_tokens
    print(f"{effort}: {output} output, {thinking} thinking, {seconds:.1f}s")
```

You get one printed line per level. If you switch to another model, delete any level from the tuple that it lacks, and replace the prompt with requests from your own app.